**Configuration review: moving Inference hooks to a new endpoint**

A Claude Enterprise team submitted this plan for changing the AI security server that gives Inference hooks their allow or deny verdicts:

```text
Operator role:  Admin
New URL:        https://hooks.example.com/verdict
Custom headers to add:
  Team_Token
  X-Anthropic-Team
  X-Forwarded-For
Existing header values: keep as saved
```

**Operator.** An **Admin** can't make this change. Configuring Inference hooks, which exist only for Claude Enterprise, takes the `organization:manage` permission in claude.ai. Assign the work to an **Owner** or the **Primary owner**, the only roles holding it.

**`Team_Token`.** Names must use standard HTTP token characters with `-` rather than `_`. Rename it `Team-Token`, and keep its value to printable ASCII.

**`X-Anthropic-Team`.** The `X-Anthropic-*` prefix is reserved. Choose another name.

**`X-Forwarded-For`.** Client-address headers such as `X-Forwarded-*` are reserved as well. When picking replacements, also avoid request-framing headers such as `Content-*` and `Host`, proxy and cookie headers, and the `webhook-*` signature headers.

**"Keep as saved."** This can't be done, for two separate reasons. A change of endpoint URL clears every stored header value, so that credentials never travel to a new destination. Apart from that, values are write-only, and saving any change to the headers requires entering all of them again. The settings won't help recover them: values are stored encrypted, and only names are displayed after saving. The operator needs every value on hand before starting.

**Header count.** The limit is 16 static headers, all sent with each verdict request so the server can authenticate the caller. Confirm that existing and new headers together fit.